**Forgetting the billing field can get a request refused**

Leaving `billing_policy` off a Claude API request normally means the operator, the organization running the app, picks up the cost. For an organization that Anthropic has limited to billing customers, self-payment isn't permitted, so the omission leads to a refusal. Writing `"bill_to": "self"` explicitly has the same result. Under Linked billing (Claude Platform OAuth, beta), such an organization sets `bill_to` to `"user_profile"` and sends the `user-profiles-billing-2026-10-01` beta header. The code that marks the refused self-paid attempt is `linked_billing_required`.